**One credential, several workspaces**

Lena's platform team holds a credential that covers more than one workspace on Claude Platform, and her C# service needs to say which workspace a given request is for. The service is pinned to version 12.45.0 of the Anthropic C# SDK, where she finds no request option for that.

Version 12.46.0 (2026-09-04) added one: a `workspace_id` request option for multi-workspace credentials. Lena upgrades to 12.46.0 or later and sets that option on her requests.

The release carried two more additions. It raised the limit on Managed Agents vault refresh tokens to 8192 characters, which matters to teams storing long refresh tokens in a vault. It also added named types for the state of organization compliance settings, which the SDK had supported in the Admin API since version 12.45.0 (2026-09-01).